The two results of a measured latency search on a Claude API workload are presented side by side. Both are the fastest eligible configuration on the chosen wait, where eligible means clearing the quality bar, holding any limit on the second wait and fitting the cost limit. One is drawn from configurations costing no more per task than the baseline, the current setup. The other is drawn from all eligible configurations. The first shows the gain with no money added, and the distance between them is what the extra dollars buy.